# Configuration review: local entries in Claude Desktop's `managedMcpServers`

An administrator submitted a `managedMcpServers` list, the Claude Desktop managed setting for an organization's MCP servers. Each local entry starts a program through `command`, and `platformOverrides` can hold values per operating system under `win32`, `darwin` or `linux`. The review applied the rules of v5.1231.0 (2026-11-10).

| Entry | Own `command` | `platformOverrides` | Verdict |
| - | - | - | - |
| `notes` | none | `darwin` has a `command` | Runs on macOS only |
| `tickets` | none | `darwin` has a `command`; `win32` has only `args` | Dropped on every device |
| `wiki` | none | `windows` has a `command` | Dropped on every device |
| `search`, twice | none | `linux` in one entry, `win32` in the other | Breaks the whole list |

**`notes`:** Accepted with a caution. Version 5.1231.0 allowed a local entry to omit `command` when at least one operating system supplies one, and the server then runs on those systems alone. Older versions drop such an entry. Update all devices first, or add the entry's own `command`, which makes the server run on every system.

**`tickets`:** Give `win32` a `command`. An operating system that has other values but no `command` removes the entry everywhere, macOS included.

**`wiki`:** Rename `windows` to `win32`. Any other name in `platformOverrides` drops the entry, unless `win32`, `darwin` and `linux` all have a `command`.

**`search`:** Merge both halves into a single entry. When two entries share a name, the app cannot read the list at all, no managed server starts, and plugins' MCP tools are blocked.

The reviewer added one more warning: should every entry in the list be dropped, the app blocks plugins' MCP tools in that case as well.